# Worked example: Python diagnostics in a Claude Code terminal session

Mara has the `pyright` package installed, so `pyright-langserver` is on her `PATH`. She has never installed `pyright-lsp`, the Claude Code code intelligence plugin that connects Claude to that language server.

She runs `claude` in a terminal and asks for a change to a Python file. After the edit, a dialog titled **LSP plugin recommendation** names `pyright-lsp`. Claude Code makes this offer when it finds a server binary on the `PATH` whose plugin is missing.

Mara picks **Yes, install**, which installs the plugin for her user account. Before restarting anything, she has Claude edit a Rust file as well. She has `rust-analyzer` on her `PATH` and no `rust-analyzer-lsp` plugin, yet no second dialog opens. Claude Code shows the recommendation at most once per session, and the Python file was the first match.

The install had printed `restart to apply`, so Mara starts a new session to load the Python language server. To test it, she asks Claude to introduce a type error in a Python file and then fix it. Under the faulty edit she sees a line of this form:

```
Found N new diagnostic issues in M files (ctrl+o to expand)
```

Claude has received the server's errors and warnings for the file. Type errors, missing imports and syntax errors that it causes reach it this way, without a compiler run. The conversation gives Mara only the summary, so she presses **Ctrl+O** to read each issue.

Had she worked in a cloud session, no diagnostics would have arrived, because Claude Code doesn't start plugin language servers there.